A support operations lead at a software firm has one developer free for a quarter and needs candidate projects for the team's Zoom Contact Center setup.

The Contact Center Integration guide in the Zoom plugin for Claude, kept in anthropics/knowledge-work-plugins, calls four use cases high-value. One is an agent notes app keyed by engagement. Another is CRM integration that uses Smart Embed events. A third is campaign-driven routing to chat or video channels. The last is a rejoin flow in a native app for video sessions that have dropped.

He compares the list with his complaints log. Customers on the mobile app keep losing video calls, so the rejoin flow goes first, and the notes app follows. For next steps, the guide points his developer to the `contact-center` skill's `SKILL.md` and `RUNBOOK.md`.